An observability platform's API key has one proper place in a Claude API OpenTelemetry destination: the value of a header. The API includes the header on every request it makes when delivering spans to the platform's endpoint. After the destination is saved, you can't read the value back in the Claude Console. The field where you enter these headers is named **Request headers**.